Before approving an agent that will reorder supplies, a manufacturing operations director asks her engineers three questions. Can we restrict it? Can we see afterward what it did? Can we check that the restrictions really hold?

According to Anthropic, customers who use Claude Managed Agents together with NVIDIA OpenShell can do all three: limit what an agent can do, review what the agent did, and confirm that the limits are in place. Managed Agents is Anthropic's suite of APIs for deploying agents, and OpenShell is NVIDIA's open source secure runtime software.

The engineers can point to a mechanism for each question. OpenShell blocks everything unless a rule allows it. Managed Agents keeps audit trails of each agent's actions, and OpenShell logs every decision it allows or blocks. OpenShell's policy prover uses mathematical proof to confirm what the agent can reach under the team's rules.